**Q: People keep calling Claude's client-side fallback "middleware." What does that mean for where the code lives?**

SDK middleware is code that runs around each request the client makes. Client-side fallback, currently in beta, is built that way, so it lives on the client object and not at your call sites. You configure it once when you construct the client, and that single setting covers every request the client sends. When a model refuses, the retry on the next model in your list happens inside the SDK, and your application holds no retry code. Keep in mind that the calls it handles are those to the SDK's beta Messages methods, such as `client.beta.messages.create` in Python.